"Some positive signals, some areas of concern" is the kind of assessment Greg can't take to his vice president. He directs an enterprise accounts team and needs each customer review to land on a status he can stand behind.

The fix in Claude Cowork is in the wording of the prompt: offer a fixed set of answers. Asking for "red, yellow, or green" makes Cowork commit to one status instead of hedging. Adding "with the reason" means the health call is defensible when leadership asks why an account got its color. Greg's request for an account health summary therefore includes this line:

```
call it red, yellow, or green with the reason in one or two sentences
```

The summary Cowork writes then carries a single color and a short justification that Greg can repeat in the meeting.